Priya runs Claude for Government for an agency with a legal office, a grants office, and a field operations office, each set up as its own organization. Before a Monday rollout meeting she needs to say which offices are stuck and why, and she has been messaging each owner for a status update.

As a tenant administrator, she can use the web portal's tenant view, which spans all organizations in the agency's deployment. She reaches it with **Switch to tenant view** in the footer. The **Readiness** page in that view lists what is blocking each organization and points to where the problem can be fixed. When she wants a closer look at the grants office, she selects its name, and the portal opens that organization's admin view, the same view its owners use to manage it.